A file may change between the moment a Claude API agent reads it and the moment the agent tries to write to it. Refusing the write in that situation is called a staleness check, and file changes made through bash cannot be held to that rule. To enforce it, promote file editing to a dedicated `edit` tool that turns away writes to files modified since Claude's last read.